**Q: Someone mentioned the "MCP Steering Group". Is that only the top leadership? And does becoming a Member get me into it?**

It is broader than the top leadership, but Members are not in it. The MCP Steering Group of the Model Context Protocol project consists of three roles together: Maintainers, Core Maintainers and Lead Maintainers. A Maintainer who looks after a single SDK therefore belongs to it, as does a Lead Maintainer with final authority over the project.

Two other roles, Member and Community Moderator, are defined in the Contributor Ladder, the project's canonical description of its roles. Both of those sit outside the Steering Group, so holding either one does not make you part of it.